Sofia's test material for a Claude extraction prompt is scattered: correct answers sit in two spreadsheets, and notes about unusual documents are in a chat thread. She wants one place that a grading script can read.

Claude Academy's Introduction to Evals course shows a simple arrangement. An eval is a test that models take, and its labeled set is the group of cases (inputs with expected answers) whose answers a person has written down. The course's fictional consultancy, Meridian, stores its labeled set in a single file, `golden.json`, with one record per case. Each record holds the case's id, its category, and the expected answer for each field. Meridian's category is `typical`, `multi_project`, or `missing_risk`, and its fields are `project_id`, `schedule_status`, and `top_risk`. Sofia can merge her spreadsheets into one such file, using categories and fields that fit her own documents.